**Comparing `amount` with `list_amount` to work out who paid**

`amount` and `list_amount` read side by side are how the payer is deduced in Linked billing (Claude Platform OAuth, beta), because the Usage and Cost Analytics API offers neither a payer filter nor a payer field. Both values come from the cost endpoint. When `amount` is 0 on a row while `list_amount` is greater than 0, the usual meaning is that the customer covered everything in that row. The word "usually" matters: this is an inference from prices and not a label returned by the API.